**"Reference bundled resources clearly"**

"Reference bundled resources clearly" is a best practice for skill instructions from Anthropic's "The Complete Guide to Building Skills for Claude". Bundled resources are files that ship inside a skill's folder, such as documentation in the optional `references/` directory. The sample instruction gives the file's path, the moment to consult it, and the topics it holds:

```markdown
Before writing queries, consult `references/api-patterns.md` for:
- Rate limiting guidance
- Pagination patterns
- Error codes and handling
```